**Putting `claude` on PATH in the GitLab job for Google Cloud's Agent Platform**

Installing Claude Code with `curl -fsSL https://claude.ai/install.sh | bash` leaves `claude` in `~/.local/bin`. In the example GitLab job for Google Cloud's Agent Platform, that folder is not on PATH, so the install step must be followed by:

```bash
export PATH="$HOME/.local/bin:$PATH"
```

Before installing Claude Code, the same job gets git through `apt-get update && apt-get install -y git && apt-get clean`. The image in which these steps run is `gcr.io/google.com/cloudsdktool/google-cloud-cli:slim`. Claude Code for GitLab CI/CD is currently a beta feature.